**Debugging a bad Claude answer from a trace, and I need the actual text that went in and came out. Which Anthropic SDK setting records it?**

Change the content mode. The Anthropic SDK's OpenTelemetry option `traces.content_mode` defaults to `metadata_only`. The value `content` makes spans include prompts and responses.

You can switch it without touching code:

```bash
export ANTHROPIC_OPEN_TELEMETRY_TRACES_CONTENT_MODE=content
```

In code, the name depends on the SDK language:

- Python: `traces.content_mode`
- TypeScript, Java, PHP: `traces.contentMode`
- C#: `Traces.ContentMode`
- Go: `option.WithOpenTelemetryTracesContentMode()`
- Rust: `Traces::content_mode()`

If your client already receives an `open_telemetry` option in code, set the mode there. That option overrides the environment variables as a whole, so an omitted content mode returns to `metadata_only`.